An agent translating a museum's exhibit catalog stopped partway because it hit its $25.00 spending ceiling. The developer's first idea is to open a fresh run and work out which entries were finished.

The existing run can continue instead. In Claude Managed Agents (beta `managed-agents-2026-04-01`), a session whose work is paused at `budget_reached` has hit its session budget, the hard spend cap. An accepted budget update sent to `POST /v1/sessions/$SESSION_ID` resumes that paused work. The new cap has to exceed the list cost already consumed. This cURL call sets $40.00, since `amount` is in cents:

```bash
curl -X POST https://api.anthropic.com/v1/sessions/$SESSION_ID \
  -H "Content-Type: application/json" \
  -H "x-api-key: $ANTHROPIC_API_KEY" \
  -H "anthropic-version: 2026-10-21" \
  -H "anthropic-beta: managed-agents-2026-04-01" \
  -d '{ "budget": { "type": "limit", "max_list_cost": { "amount": "4000", "currency": "USD" } } }'
```